**Q: What does a managed wrapper class around the Zoom Video SDK look like? How would C# get hold of it, and what can it call?**

The example in the Zoom plugin's SDK wrappers guide (Anthropic's knowledge-work-plugins repository) is a C++/CLI class declared as `public ref class ZoomSDKManager sealed` in the `ZoomVideoSDK::Wrapper` namespace. It is a singleton: one object is created with `gcnew ZoomSDKManager` and reached through a static `Instance` property. Three methods initialize the SDK from a DLL path, join a session and leave it. An excerpt:

```cpp
public ref class ZoomSDKManager sealed {
public:
    static property ZoomSDKManager^ Instance {
        ZoomSDKManager^ get() { return m_Instance; }
    }

    bool Initialize(String^ sdkDllPath);
    bool JoinSession(String^ sessionName, String^ token, String^ userName);
    void LeaveSession();

private:
    static ZoomSDKManager^ m_Instance = gcnew ZoomSDKManager;
};
```